Failing loudly on a missing `AGENTCORE_AGENT_ID`, instead of defaulting to the original runtime ID, is one of the fixes that LEARNINGS.md prescribes in Anthropic's archived riv2025-long-horizon-coding-agent-demo. The others also move values into the environment. The Python step receives `AWS_ACCOUNT_ID` and `AWS_REGION` through `env:`, the `boto3.client('bedrock-agentcore', ...)` call takes its region from `os.environ['AWS_REGION']`, and the agent ARN is built like this:

```python
AGENT_ARN = f"arn:aws:bedrock-agentcore:{os.environ['AWS_REGION']}:{os.environ['AWS_ACCOUNT_ID']}:runtime/{os.environ['AGENTCORE_AGENT_ID']}"
```

All of these changes apply to the GitHub Actions workflow `stop-agent-on-close.yml`.